**Q: Where does the Claude Academy Vertex AI course talk about sending images and caching prompts? I don't see modules with those names.**

Both topics sit inside the "Features of Claude" module of the Claude Academy course "Claude with Google Cloud's Vertex AI". The module has lessons on extended thinking, image support and citations, followed by three lessons about caching: "Prompt caching", "Rules of prompt caching" and "Prompt caching in action". It comes after the Retrieval Augmented Generation module and before the Model Context Protocol module, and it ends with a quiz on features of Claude.